A developer at a bicycle retailer is building a storefront page that must ask for a part's stock level and get the answer back in the same request. The company's systems are already connected through Celigo, and he wants a web address that his page can call directly.

What he needs is a Celigo API, and the `building-apis` skill in the Celigo plugin for Claude is meant for building one. Celigo APIs are custom HTTP endpoints that let external systems push or query data synchronously through Celigo integrations. The synchronous part suits his case, because the storefront waits for the reply to its query. The skill's listed uses include creating APIs and proxying authenticated requests, so it also applies when an endpoint should pass an authenticated call along to another system.